**No Claude account here, just Global Admin rights. What Graph calls add the Claude Microsoft 365 connector apps to my tenant?**

Sign in to Microsoft Graph Explorer (developer.microsoft.com/en-us/graph/graph-explorer). These requests require the `Application.ReadWrite.All` permission, so consent to it in Graph Explorer before sending anything. Add **M365 MCP Client for Claude** first:

```http
POST https://graph.microsoft.com/v1.0/servicePrincipals

{"appId": "08ad6f98-a4f8-4635-bb8d-f1a3044760f0"}
```

Then add **M365 MCP Server for Claude**:

```http
POST https://graph.microsoft.com/v1.0/servicePrincipals

{"appId": "07c030f6-5743-41b7-ba00-0a6e85f37c17"}
```

Adding the two apps is only the first step of approving the Microsoft 365 connector. You still need to open an admin consent link for each app and accept its permissions.